**Before and after: giving one Anthropic Java SDK client its own tracing setup**

A developer is debugging a Java service locally and wants to read one client's OpenTelemetry spans (records of individual operations) in the terminal, with the content mode set to `CONTENT`. The client currently looks like this:

```java
var client = AnthropicOkHttpClient.fromEnv();
```

The revised version makes three changes.

```java
import com.anthropic.core.opentelemetry.OpenTelemetryContentMode;
import com.anthropic.core.opentelemetry.OpenTelemetryOptions;

var tracerProvider = SdkTracerProvider.builder()
    .addSpanProcessor(SimpleSpanProcessor.create(LoggingSpanExporter.create()))
    .build();

var envOptions = OpenTelemetryOptions.fromEnv();
var client = AnthropicOkHttpClient.builder()
    .fromEnv()
    .openTelemetry(envOptions.toBuilder()
        .tracerProvider(tracerProvider)
        .traces(envOptions.traces().toBuilder()
            .contentMode(OpenTelemetryContentMode.CONTENT)
            .build())
        .build())
    .build();
// ... make calls ...
tracerProvider.close();
```

First, it builds a tracer provider whose `SimpleSpanProcessor` wraps a `LoggingSpanExporter`, which prints every span to the console. The `.tracerProvider(tracerProvider)` call assigns that provider to this client, and `tracerProvider.close()` runs once the traced calls are done.

Second, the new options grow out of `OpenTelemetryOptions.fromEnv()`. Starting there with `toBuilder()` preserves the options that `fromEnv()` read, so only the edited settings change.

Third, the content mode is set on the nested `traces` options. The code derives a builder from `envOptions.traces()`, sets `contentMode`, builds it, and passes it back through `.traces(...)`.

The listing needs two of the SDK's four tracing-related imports. The remaining pair, `com.anthropic.core.RequestOptions` and `com.anthropic.core.opentelemetry.OpenTelemetryRequestOptions`, comes in when a single call carries its own tracing options, such as a conversation ID.